The restock skill in Anthropic's Small Business plugin sets two limits on what Claude may put in a reorder. First, Claude is told not to reorder a zero-velocity item, meaning one with no sales. Second, Claude is told not to size a reorder without subtracting the stock that is already inbound. The skill explains the second rule by its cost to the owner: double-ordering a slow item buries cash for years.